**Plugin availability in claude.ai organization settings**

Availability is the per-plugin setting, such as **Installed by default** or **Required**, that an administrator chooses when managing plugins for an organization on claude.ai, on a Team or Enterprise plan. It can be set for everyone or for user groups. Administrators can also control what members are able to add themselves. Availability is set in **Organization settings > Plugins & skills**, or in **Plugins** if the organization settings list **Policy** as its own page.